**Q: I've administered Claude Enterprise for a while and plan to tidy up our Microsoft 365 write tool settings early. If I block two tools in Connectors and hit save, what happens to the rest, and when?**

The save takes effect immediately. Anthropic's Claude changelog states that saving Microsoft 365 write tool settings in Connectors applies at once, so the tools you left unblocked turn on at that point. It also warns that members' earlier "Always allow" choices can take effect, which means Claude may stop asking before using those tools. A tool set to "Always allow" may be used without asking anyone first, including in "Automatically approve" mode and in some scheduled tasks. Block every tool you want off before saving.